To let every @Claude session read from GitHub while only chosen channels can push or merge, an administrator can create two identity profiles. Read access comes from a profile bound at org scope, carrying read-only GitHub permissions and broad network rules. Write access comes from another profile, attached to nothing but the agent scopes (channels) where pushing or merging should be permitted. This two-profile arrangement is a best practice recommended by the `config-guide` skill in claude-tag-troubleshoot, Anthropic's Claude Code plugin for setting up and debugging @Claude.